Retired electrician Joan has noticed that she spots weak points quickly when Claude explains wiring, while she accepts its answers on tax or gardening with few questions. She wonders what that difference means.

The Expert Discernment exercise in Claude Academy's AI Fluency Framework Foundations course is built around that observation. You evaluate three explanations from Claude on a subject you know well, and the goal is to recognize how domain knowledge enhances your ability to critically assess AI outputs.

The exercise closes with a reflection held with Claude in the same chat. Joan would discuss what specific knowledge let her identify strengths or weaknesses, how someone without her expertise might struggle to discern the quality of the explanations, and what this teaches about the relationship between domain knowledge and effective Discernment, the competency of evaluating AI work.